**Q: I'm assuming Firefox gets the same features as Chrome in the Zoom Meeting SDK for Web. Right?**

A: No, Firefox falls short in three places. According to the browser-support reference in the Zoom plugin for Claude, a partner-built plugin in anthropics/knowledge-work-plugins, Firefox has no WebRTC video, because it uses a different implementation. It also has no tab audio sharing, and it lacks the Stay Awake feature, which relies on the WakeLock API. Chrome supports all three in the reference's feature matrix, with conditions: tab audio sharing requires SharedArrayBuffer, and Stay Awake needs Chrome 116+. Firefox does still support sending and receiving audio, screen sharing and virtual backgrounds.